**Preflight numbers for a plugin packaging script**

*Writing a local check before we publish to Claude Enterprise. My zip is 90 MB but expands to 260 MB. I assume only the zip size counts? What else should I measure?*

Both sizes count, and yours fails. The Plugins API caps uncompressed files at 200 MB in total, separately from the 200 MB request body limit. An oversized body returns `413` with error type `request_too_large` instead of `400`.

Your script should also check:

- File count: 5,000 at most, which Anthropic can raise.
- Path depth: 12 levels, counting the file name and any top-level folder that wraps the archive.
- Path length: 472 characters, again including that wrapping folder.
- File name length: 255 characters.

These limits apply to creating a plugin and to creating a version.